`BucketName` names the S3 bucket that the Enterprise Frontier Safeguards (EFS) CloudFormation template creates in the customer's AWS account. Permitted characters are lower-case letters, digits and hyphens; dots are not accepted. The value cannot be chosen freely at deploy time. If the file came from the Claude Console, it is the name entered there, and if another company registers the bucket, it is the name given to that company.